**Q: Okay, so I've heard enums in Python tools need "real" JSON Schema. Where does that go, exactly? An example would help a lot.**

It goes in the third argument of the `@tool` decorator, after the tool's name and description, where a simple dict like `{"value": float}` would otherwise sit. In the Python Claude Agent SDK that simple form has no enum support, so you write the whole schema: an object type, its `properties`, and a `required` list.

```python
from claude_agent_sdk import tool


@tool(
    "convert_units",
    "Convert a value from one unit to another",
    {
        "type": "object",
        "properties": {
            "unit_type": {
                "type": "string",
                "enum": ["length", "temperature", "weight"],
                "description": "Category of unit",
            },
            "value": {"type": "number"},
        },
        "required": ["unit_type", "value"],
    },
)
async def convert_units(args):
    ...
```

The `"enum"` list constrains `unit_type` to `length`, `temperature` or `weight`.